Circleback was founded by Kevin Jacyna and Ali Haghani, who had both watched critical information go poorly captured before they started the company. Jacyna described his own experience in Anthropic's case study on Circleback: “As a software engineer, I’d call someone who understood a problem, get the context I needed, but then lose critical details after we hung up.” He added that important information was constantly disappearing into Slack threads across the organization.